Two retries, the default in the beta Anthropic Rust SDK, may be too few for one important call to the Claude API. That call can be given five without changing the client. The number can also be set once on the client builder for every request, where 0 turns retrying off. Both levels use the method named `max_retries()`.

```rust
let message = client.messages().create(params).max_retries(5).await?;
```

```rust
let client = ClientBuilder::from_env().max_retries(0).build()?;
```